The `material-contract-schedule` skill in anthropics/claude-for-legal says how the status of a material contracts disclosure schedule changes on delivery. Once the schedule is delivered as an exhibit to the executed purchase agreement, the skill says, it "is a deal document and is not privileged." For that reason the skill includes the instruction to "strip any internal annotations before delivery." It treats working drafts from before delivery differently, as inheriting the privilege of the diligence materials behind them.